While moving a car-rental help assistant from the Messages API to Claude Managed Agents (beta), a developer considers dropping the list of permitted sites. His reasoning is that the agent can only open addresses already seen in the session.

That rule exists: `web_fetch` opens only URLs that have appeared through an accepted source. It reduces the chance that injected text, meaning instructions planted in content the agent reads, builds a URL that carries private data. It doesn't close every path. End-user text, search results, fetched pages and custom tool results can all still add URLs, so a renter's message could introduce any address. Keep `allowed_domains` set on `web_fetch`, naming only the sites the agent needs.

He should also recheck his assumptions from the old code. The Messages API applies a similar URL rule, but its list of accepted sources is different.